Fallback credit redemption on a Messages API request is restricted for code in a `limited` cloud sandbox of Claude Managed Agents (beta, header `managed-agents-2026-04-01`). A developer who runs into this can move the call out of the sandbox. After the 400 fallback credit error, there is a second option, which is to send the request again without the credit. Claude Code and the Claude Agent SDK carry out that credit-free retry themselves.